Having spent a year approving commands one at a time in his terminal, a developer named Felipe waits in Slack for Claude to ask before each step. No question arrives. Later, an action that his team considers routine gets stopped, and he wonders where to click to let it through.

Claude Tag, Anthropic's Slack app, doesn't rely on the in-the-moment permission prompts that Felipe knows from Claude Code. Its sessions run in auto mode, in which Claude's permission checker reviews each action and can stop it. Approval happens ahead of time and belongs to an admin, who pre-approves routine actions with auto mode allow rules. Felipe should tell his admin which routine action was stopped and ask for an allow rule that covers it.